**Q: Which organization-level admin endpoints can I script against on Claude Platform on AWS?**

Four groups of Admin API routes are available there, and no others:

- Workspace routes, under `/v1/organizations/workspaces`
- External key (encryption key) routes, under `/v1/organizations/external_keys`
- Telemetry destination routes, under `/v1/organizations/telemetry_destinations`
- Usage and Cost Analytics API routes: `GET /v1/organizations/analytics/usage` and `GET /v1/organizations/analytics/cost`

Each route needs its matching AWS IAM action, for example `aws-external-anthropic:CreateWorkspace` for `POST /v1/organizations/workspaces` or `aws-external-anthropic:RegisterKey` for `POST /v1/organizations/external_keys`. An Admin API route outside these four groups isn't offered on Claude Platform on AWS, and the gateway denies public routes that have no IAM action mapping.